**We run a field service team. Could the Mapbox connector for Claude help decide which technician goes to which job?**

A dispatch dashboard is one of the things the Mapbox connector's listing in the Claude marketplace says you can build. As described there, the dashboard places your technicians and today's jobs together on one map. Each job is then assigned to whoever can actually get there fastest, judged by real drive time, and every route is drawn. You would describe the dashboard you want, and Claude builds it with live Mapbox data, the location data the connector gives Claude access to.